Abo Fles Pane, the plugin that adds a pane for Abo Fles beside the chat, has a single entry under "What's included" in its Claude marketplace listing. That entry is `register.tsx`, and its component type is given as Hook. No other component is named there. The plugin is a companion of the Abo Fles plugin and needs it.